**Q: In the Python example from Anthropic's customer support agent guide, what owns the Claude client, and where is the chat history kept?**

The `ChatBot` class in `chatbot.py` owns the client and encapsulates all interaction with the Anthropic SDK. `load_dotenv()` runs first, and the constructor then creates the client with `Anthropic()`. History lives in `session_state.messages`, on the session state object passed to the constructor.

```python
from anthropic import Anthropic
from dotenv import load_dotenv

load_dotenv()

class ChatBot:
    def __init__(self, session_state):
        self.anthropic = Anthropic()
        self.session_state = session_state
```

Two main methods split the work. `generate_message` calls the API to generate a message. `process_user_input` processes each incoming user input, appending it to `self.session_state.messages` and passing that list to `generate_message`.